**Why an old worktree survived Claude Code's cleanup**

An old git worktree can stay on disk for reasons beyond pending work in its own files. You may have made it with `git worktree add` somewhere outside `.claude/worktrees/`. One of the git config errors that prevent worktree creation may be in effect. On Claude Code v2.1.274 or later, a checked-out submodule might contain modified or untracked files, or the submodules might be impossible for Claude Code to inspect. Each of these makes Claude Code's periodic sweep of subagent and background-session worktrees leave it in place.